# Welcome Note for an Engineer Inheriting the Workflow Run Integration

You are taking over the code that watches dynamic workflow runs in Claude Managed Agents, a beta feature whose `managed-agents-2026-04-01` header the SDK sets automatically. A run is what the session's agent starts for work with many pieces, such as hundreds of documents. You never see the workflow itself or the agent's calls that manage it, only events. They arrive on the primary thread's stream, they also come back when you list the session's events, and they have no webhooks.

There are seven event names, each beginning with `workflow_run.`, and they sort into four families:

- **Creation:** `created`
- **Status:** `status_running`, `status_idle`, `status_ended`
- **Errors:** `error`
- **Phases:** `phase_started`, `phase_ended`

Learn the two bookends first. `workflow_run.created` introduces a run. It gives you the `workflow_run_id`, recognizable by its `wrun_` prefix, along with `name`, `description` and `phases`, and a status event follows it. The `name` has two possible authors: the model may have written it, or the server may have assigned it. The `description` is `null` whenever the workflow provides none, so display code needs a fallback for that field.

At the other end is `workflow_run.status_ended`, which is always the final status event for its run. Its `result` is a union on `type` with these shapes:

```json
{"type": "completed"}
{"type": "stopped"}
{"type": "error", "error": {"type": "...", "message": "..."}}
```

A `completed` result means the workflow finished, which is not a sign that the work passed. The set of `result.type` values can grow, so handle an unknown value as a run that ended some other way.